**What happens to DMs if I switch Claude Tag off for a Slack workspace?**

DMs from members without a Claude account stop billing to your organization, while one-to-one DMs from members who have connected a Claude account keep working. The larger effect is on channels: Claude stops responding in every channel that follows that switch.

The control is the workspace's **Enable Claude Tag in this workspace** switch. For a workspace that follows the **Slack** page, it's that page's **Respond in all channels** switch, which may be labeled **Respond in channels**. Open the workspace's page or the **Slack** page from the **Channels** tab under **Claude's access**, and look at the top of the **General** tab.